**Independent tool calls arriving one at a time**

A developer may watch Claude request one tool, then request a second in a later message even though neither call depends on the other. That sequential pattern is less efficient than issuing both requests simultaneously. According to the Claude Academy course "Claude with Amazon Bedrock", it occurs because some Claude versions don't parallelize tool calls as often as expected, despite Claude's native ability to return several tool requests in a single message. The behavior is an underuse of parallel tool calling.